**Note the session IDs when testing refusals**

To prove that the authorization server turns away bad requests, keep the IDs of two sessions and look them up in the self-hosted Claude Managed Agents server logs. One runs an unrecognized agent on the same MCP entry and vault, and should log `invalid_grant` as its `answer`. The other runs the allowed agent on a test vault whose credential adds just one thing, an existing off-limits scope, and should log `invalid_scope`; lacking that, the administrator must confirm the issued token excluded it. Both lines carry `cause` `grant_refused`, the refusal of a workload authorization grant (beta).